Before announcing a plugin rollout, an IT administrator named Greg needs to tell developers when the change takes hold in terminals and in pipelines. Two Claude Code keys are involved: `extraKnownMarketplaces` registers a plugin catalog, and `enabledPlugins` names the plugins from it. Timing depends on where he sets them.

In managed settings, the organization-wide policy, both keys apply at session start. That holds for interactive terminal sessions on every machine that receives the settings. It also holds for `-p` and CI runs, where the installs happen in the background.

A repository's `.claude/settings.json` treats the keys differently. Claude Code applies `enabledPlugins` in both kinds of session, at session start in the interactive terminal. `extraKnownMarketplaces` needs trust: it applies after trust is accepted interactively, and in `-p` and CI only in trusted folders.